**Q: The field is called `match_subject_prefix`, so it always does prefix matching, right?**

No, despite the name. In the `platform_federation_rule_created` activity from the Claude API's `GET /v1/compliance/activities`, the optional `match_subject_prefix` is the matcher that an OIDC federation rule applies to the token's `sub` (subject) claim, if one was set. It behaves in three ways:

- A value ending in `*` is a prefix match. "repo:acme/*" matches subjects that begin with "repo:acme/".
- Any other non-empty value must match the subject exactly.
- An empty value matches any subject.

A related optional field, `match_audience`, records the token audience that the rule matches, if an audience was set.